Some services issue access tokens in exchange for a signed JWT, following RFC 7523. Claude Tag can obtain such a token for a Bundle's sessions when given the HTTPS exchange URL (`token_endpoint`), the `iss` claim (`issuer`), the `aud` claim (`audience`) and an RSA key (`private_key`). The key must be unencrypted PEM, and responses never include it. All four are required by the `oauth2_jwt_bearer` type of the beta Create Bundle Credential endpoint in the Claude API.

```json
"auth": {
  "type": "oauth2_jwt_bearer",
  "token_endpoint": "https://login.example.org/oauth/token",
  "issuer": "my-app",
  "audience": "https://login.example.org",
  "private_key": "<PEM RSA private key>"
}
```